**I gave the MCP Inspector a TLS key and certificate, and now my MCP App's frame is blocked. I assumed the cert covered everything?**

It doesn't. `INSPECTOR_TLS_KEY_PATH` and `INSPECTOR_TLS_CERT_PATH` cover the UI listener only. The Apps tab of the MCP Inspector web client loads an MCP App (a tool that carries UI) from a separate sandbox listener, and by default the sandbox URL is plain `http` on the bind address. An `https://` Inspector page embedding an `http` frame is mixed content, so the frame gets blocked.

The result is identical when the page is `https` because a proxy sits in front of it. If you run behind a TLS reverse proxy, set `MCP_SANDBOX_FULL_ADDRESS` (and `MCP_APP_ORIGIN_FULL_ADDRESS`) to the public `https://` address where the browser reaches each listener. Neither address may share an origin with the Inspector UI.